# Hardening recipe: serve a short allowlist from a large MCP server

An internal platform server may expose far more tools than one agent needs. This recipe narrows them for a `claude-opus-5-6` agent in Claude Managed Agents (beta, header `managed-agents-2026-04-01`). A Python SDK `EnvironmentWorker` in a self-hosted sandbox serves the chosen tools as custom tools, meaning tools that your code executes.

**Reason to filter.** Names, descriptions, and results of wrapped tools land in the model's context. They count as untrusted input and can sway what the agent does with other tools, including `bash` on the worker host. Wrap a server only if you operate or trust it, and declare only the tools that you intend the agent to use. Custom tools default to `always_allow`, so add a `permission_policy` to each declaration.

```python
ALLOWED = {"get_order_status", "list_shipments"}

async with (
    streamable_http_client(MCP_SERVER_URL) as (read, write, _),
    ClientSession(
        read, write, read_timeout_seconds=timedelta(seconds=60)
    ) as mcp_session,
    AsyncAnthropic(auth_token=environment_key) as client,
):
    await mcp_session.initialize()
    listed = await mcp_session.list_tools()
    mcp_tools = [
        async_mcp_tool(tool, mcp_session)
        for tool in listed.tools
        if tool.name in ALLOWED
    ]
    await EnvironmentWorker(
        client,
        environment_id=environment_id,
        environment_key=environment_key,
        workdir="/workspace",
        tools=lambda env: [*beta_agent_toolset_20260401(env), *mcp_tools],
    ).run()
```

Apply the same `ALLOWED` set where you declare the tools on the agent. The code needs `mcp >= 1.24`, and `/workspace` must exist before the worker starts.

**Budget.** Two wrapped tools and the built-in toolset fill three entries of the agent's `tools` array, whose maximum is 256.

**Timeout.** `read_timeout_seconds` is set to 60 seconds on the MCP client. A tool call that hangs then comes back as an error result and does not remain stalled, which makes the failure faster and clearer.